Amara leads a compliance team whose company uses Claude on the Enterprise plan. Her team already has a dashboard for oversight work, and she asks whether Claude activity can appear there and be checked without someone reading through it by hand.

Anthropic's Compliance API is meant to help Enterprise organizations better meet regulatory requirements. Because it provides real-time programmatic access to Claude usage data and customer content, compliance teams can build continuous monitoring and automated policy enforcement systems with it. Administrators can do three further things: integrate Claude data into existing compliance dashboards, automatically flag potential issues, and manage data retention through selective deletion. Amara's team would bring the Claude data into the dashboard it has and build its monitoring on top of the API.